Yesterday Kenji switched to a small, fast model to rename a few variables. This morning every new session opens on that same model, and he keeps switching back by hand.

In Claude Code, `/model` saves the choice as the default for new sessions by writing the `model` field in user settings. That happens when he presses `Enter` in the picker, and also when he types a name directly, as in `/model haiku`, which behaves like `Enter`.

For a temporary change, he should open the picker without an argument:

```text
/model
```

Then he presses `s` on the row of the model he wants. This switches the current session only and leaves his default unchanged. If he prefers another key, the action to rebind is `modelPicker:thisSessionOnly`. To restore a default now, he can type `/model opus`, which saves Opus for new sessions.